**Under HIPAA readiness, Claude in Chrome's local sessions get the 30-day window like other local sessions, don't they?**

No. The 30-day figure is how long local session transcripts are retained in organizations with HIPAA readiness enabled, but Claude in Chrome's local sessions aren't captured at all while that setting is enabled for the organization. They also aren't captured while zero data retention (ZDR) is in effect for those sessions.

The sessions in question are the browser extension's conversations that run on the user's machine, in the classic side panel or from a scheduled shortcut. The Compliance API's local session endpoints (Claude Enterprise) label them `product_surface` `claude_in_chrome`. Conversations that ran under either condition won't be there to export.